When new clients of a self-hosted Claude Managed Agents server are left waiting to connect, the server may be at its connection ceiling. A waiting connection proceeds after another closes, or ends when the client gives up. The ceiling covers everything open on the listen address `server.addr`, including event streams, worker polls, and health probes, so on Kubernetes a full server can leave probes waiting long enough for the kubelet to restart the pod. The ceiling is `server.max_connections` (`CMA_SERVER__MAX_CONNECTIONS`), which is unlimited at its default, `0`.